**Q: If I let Claude close its own tasks in Slack, how do I know the work is right? I don't have time to retrace everything it did.**

Ask for proof as part of the task. In Claude Tag, Claude closes a thread on its own when an objective check passes, as in "Done when CI is green." For those tasks, tell Claude to attach evidence such as the source link, the chart, the test output or the diff:

```text
@Claude fix the failing export test. Done when CI is green. Attach the test output and the diff.
```

With that proof in the thread, you can confirm the work without going through every step Claude took. The CI condition in this example requires that Claude has access to CI.